**Suppose the Claude API has something that the C# library doesn't model yet. Does that force us to drop the SDK for that piece of work?**

It doesn't. The Anthropic C# SDK supports working with parts of the Claude API that are undocumented or not yet supported. Its types exist to make the documented API convenient: you fill in a `Params` class such as `MessageCreateParams`, pass it to the matching method such as `client.Messages.Create`, and receive a C# class such as `Message`. That typing doesn't confine you to the documented surface, so a missing type isn't by itself a reason to leave the SDK. Both cases are covered: functionality that is undocumented, and functionality that isn't supported yet.